**Re-enabling a disabled MCP server from Agent SDK code**

At the Claude Code prompt, a turned-off MCP server is switched on again from `/mcp`. An Agent SDK application does the same job with a method call. While the server is off, Claude Code doesn't connect to it and its tools don't run. A Python application restores it by passing `True` for `enabled` to `toggle_mcp_server()`, and a TypeScript application passes `true` for `enabled` to `toggleMcpServer()`.